**Setting up HD in the Zoom Meeting SDK**

A container narrower than 1280 or shorter than 720 causes 720p video to be downscaled in the Zoom Meeting SDK, so a `getBoundingClientRect()` check can warn about it. The container itself is styled `width: 100%; max-width: 1280px; aspect-ratio: 16/9` to stay responsive. The resolution is requested at initialization: the HD Video Resolution guide of the partner-built Zoom plugin, in Anthropic's knowledge-work-plugins repository, gives `ZoomMtg.init` a `videoResolution` of `'720p'` or `'1080p'`.

```html
<div id="zoom-container" style="width: 100%; max-width: 1280px; aspect-ratio: 16/9;">
  <!-- SDK renders here -->
</div>
```

```javascript
// Ensure container meets minimum size for HD
const container = document.getElementById('zoom-container');
const rect = container.getBoundingClientRect();

if (rect.width < 1280 || rect.height < 720) {
  console.warn('Container too small for 720p - video will be downscaled');
}

ZoomMtg.init({
  leaveUrl: 'https://your-site.com',
  disablePreview: false,
  videoResolution: '720p',  // or '1080p'
  success: () => {
    console.log('Init success');
  }
});
```